A lawyer reviewing a drafted memo needs to tell research-tool citations from those still to be checked, to avoid waiving privilege by accident, and to keep anything from being filed, sent or executed without a clear go-ahead. Source tags on citations address the first concern, conservative privilege marking the second, and an explicit confirmation gate on consequential actions the third. Anthropic's README lists these three safeguards for the AI Governance Plugin, `ai-governance-legal`, in the claude-for-legal GitHub repository.